**`claude.yml` and `claude-code-review.yml` during uninstall**

`claude.yml` and `claude-code-review.yml` are the workflow files to look for in `.github/workflows/` when removing a Claude Code GitHub Action that was installed through quick setup, the `/install-github-app` command. `claude-code-review.yml` is present only if the review workflow was selected. More generally, any workflow that uses `anthropics/claude-code-action` should be deleted. With those files gone, the Claude Code GitHub Action no longer runs.